A developer at a small asset manager is building an agent that already knows which company and which figure it wants on each run. She does not want open-ended searching. She wants the agent to ask a structured question and get S&P Global data back through an API.

The Claude marketplace lists a plugin for this case, called S&P - Deterministic Retrieval, at claude.com/marketplace/plugins/s-p-global. Its tagline is "Deterministic access to S&P Global data". The listing says that it provides structured, API-driven access to S&P Global data for LLMs and agent-based systems that know exactly what they need, which matches an agent whose requests are specified in advance. To connect it, she opens the listing and uses its "Add to Claude" link.